**Blank output means that install has no CA and I can ignore it, yes?**

*It carried traffic on our Claude Enterprise MCP tunnel for a while. Now the CA fingerprint command shows nothing during the tunnel check.*

No. For an install that has ever connected to this tunnel, empty output doesn't clear it. Its proxy can be using an old certificate authority (CA) that the command doesn't print. Look up the old fingerprint in your records and add it to the list of CAs that should be on the tunnel.

Handle it the same way if such an install prints a fingerprint that an Owner doesn't find under **Certificates** on the tunnel's page. If you have no record of the old fingerprint and a running proxy might still serve that CA, the Owner revokes no certificate on the tunnel.